The founder of a small startup is weighing whether a company his size can get help when its AI workload grows faster than expected. Anthropic's case study of Sett, which makes interactive mini-game ads for mobile game studios, offers one example. It lists Sett as a small software company in the EMEA region, using the Claude Platform, with AWS as its partner. Once Sett decided to build on Claude, implementation moved quickly, and the teams at Anthropic and Amazon Bedrock supported Sett on operational aspects. The case study says that support helped resolve scaling challenges efficiently while Sett put its own effort into building evaluation systems.